`text_editor_code_execution_tool_result` reports the results of file operations in a Claude API response that uses the code execution tool, the server-side tool that runs code in a sandboxed container. It corresponds to `text_editor_code_execution`, which Claude uses to create, view and edit files. Code execution output goes in a different block, `bash_code_execution_tool_result`, which pairs with the shell-command capability `bash_code_execution`. That second block has a `return_code` field, and an application checks it to learn whether the run succeeded or failed.